An identical response from the Compliance API's Security posture endpoint can earn different verdicts on two consecutive daily checks. Take an attestation with `state` `review_due` on `oauth_conditional_access` and no stored Activity Feed activity. Your first run for the organization says Look into (row 10 of the decision table) and immediately stores a stand-in record, called a placeholder, without review. The second run has that record to compare, says Expected, and has you act a single time on `review_due`, because the attestation is not in effect. That second verdict comes from row 5.